Ten numbered headings carry a binder report from its overview to its gaps. Summary (0) opens it, followed by Binding evidence beyond the objective (1), Function (2), and Specificity and species cross-reactivity (3). Robustness (4), Native context (5), Developability (6) and Interface metrics (7) come next. The report ends with Candidates set aside (8) and Not checked, and why (9). This outline is the dossier template of the binder-gauntlet skill in Anthropic's life-sciences GitHub repository.